A benchmark, as the Claude Academy course AI Fluency for Scientists (beta) defines it, is a standard test for AI models. Every model takes the same test, so their scores can be compared. It has three parts:

- **Tasks:** a fixed set of questions or problems.
- **Answers:** the correct result for each task, decided in advance.
- **A score:** the percentage of tasks the model gets right.